Budget spreadsheets for film productions are assembled by an agent running `claude-sonnet-5`, with `claude-opus-5-6` available for strategic guidance. Its developer wonders whether prodding the agent early to ask for that guidance will produce better spreadsheets.

Here the feature is the advisor tool (beta on the Messages API, header `advisor-tool-2026-03-01`): Sonnet is the executor that does the work, and Opus is the advisor it consults. The prod is a mid-conversation nudge, a user message reminding the executor to call the advisor.

Anthropic's tests, reported for Sonnet executors as a family, showed no measurable change in pass rates. The reminder did change behavior: 74 percent of Sonnet attempts nudged at turn 2 called the advisor immediately. Nudging Sonnet is allowed, but timing matters. Record when the executor first calls on its own; if that reliably starts at turn N, place the nudge later than N so it doesn't displace a better-timed call.